A backend developer is debugging two failed calls that Claude made from a Slack thread through his company's own proxy. One went to GitHub and one went to an internal API. The record of the GitHub call shows a status code and part of the payload, while the other record shows neither.

Both records are Claude Tag network events, from the **Network events** export on the **Activity** page, and the difference is expected for a self-hosted Agent Proxy. An event for a request the proxy forwards holds no response status and no body. An event for GitHub traffic that the proxy relays to Anthropic also holds the response status and up to the first 4 KB of the request body and of the response body.

Anthropic removes common secret patterns from those bodies, and removes the credential values it added from the response body, but only on a best-effort basis.